Explicit instructions and examples are the two general tools for dealing with expected edge cases in Claude ticket routing. An edge case here is a scenario in which Claude might misclassify a ticket, such as an indirect request, an emotional message or a ticket with several issues. Both tools go into the classification prompt and show how Claude should handle the case. Consider them as well for edge cases unique to a given support operation.